An agent task that needs one or several GitHub repositories is supported in Claude Managed Agents. Mounting several at once is known as multi-repo mounting, and replacing the token is known as token rotation; both are parts of the product's GitHub support. The resource that a developer uses for all of this is called `github_repository`.